**`handleItem()` and `HandleItem` with signal handling**

`handleItem()` (TypeScript) and `HandleItem` (Go) make an `EnvironmentWorker` service one already-claimed work item in a per-session container for self-hosted Claude Managed Agents (beta). The worker installs no signal handlers, so each entrypoint maps SIGTERM and SIGINT to cancellation. TypeScript aborts a controller whose `signal` was given to the worker, and Go hands the method a context tied to those signals.

```typescript
const controller = new AbortController();
process.once("SIGTERM", () => controller.abort());
process.once("SIGINT", () => controller.abort());
await new EnvironmentWorker({ client, workdir: "/workspace", signal: controller.signal }).handleItem();
```

```go
ctx, stop := signal.NotifyContext(ctx, os.Interrupt, syscall.SIGTERM)
defer stop()
environments.NewEnvironmentWorker(client, environments.EnvironmentWorkerOptions{Workdir: "/workspace"}).
    HandleItem(ctx, environments.HandleItemOptions{})
```